A recipe-scaling app switches one workflow to `claude-haiku-4-5-20251001`. The request is accepted, yet the code Claude writes no longer calls the app's ingredient-price tool from inside the sandbox. The developer rechecks her tool definition and sees `code_execution_20260120`, just as before.

This is expected behavior of the Claude API code execution tool on Claude Haiku 4.5. The model accepts both the `code_execution_20260120` and `code_execution_20260521` tool types. However, programmatic tool calling, which lets sandboxed code call the request's other tools, isn't available on it. REPL state persistence depends on programmatic tool calling and is missing too. On Claude Haiku 4.5, both newer versions therefore behave like `code_execution_20250825`, with Bash commands and file operations.

Moving to `code_execution_20260521` would change nothing on this model. To have code call the price tool, she needs to run that workflow on another supported model.